`claude-fable-5-2` identifies Claude Fable 5.2, a model that needs no access approval on the Claude API. Beyond the Claude API, it is available on Amazon Bedrock (`bedrock-runtime`), Claude Platform on AWS, and Microsoft Foundry. It is also available through Claude Models on Google Cloud in both forms, the Anthropic managed one and the Google managed one.